Because Anthropic looks inside the bucket first, a Claude Platform organization can't revoke access early when it retires customer-owned Amazon S3 storage in the Enterprise Frontier Safeguards (EFS) beta. The access stays until the delete completes. The organization should also have waited for `slab/` and `media/` to hold nothing, in both locations where they can appear: the bucket's top level and beneath `safeguards-data/`. With those prefixes empty and access intact, it is ready to delete the storage destination, which ends Anthropic's use of the bucket.